In beta on supported Claude models, compaction on demand runs through the InvokeModel API on Amazon Bedrock (`bedrock-runtime`), not through Converse. A request asks for a summary, and the response holds exactly one `compaction` content block. The `compact-2026-09-04` beta accompanies that first request, and it must be sent again, in the same way, on every later request that includes the block.